**`ask_user_question_unanswered_v1`**

`ask_user_question_unanswered_v1` is one of the names that can appear in `capabilities`, the array of implemented protocol behaviors on `SDKSystemMessage`, which is the TypeScript Agent SDK's system initialization message. Its presence means your application can mark a skipped `AskUserQuestion` question with `unanswered`. Claude Code advertises this capability in v2.1.312 or later.